Access Transparency, which records human access to customer content by Anthropic personnel, covers both Claude Platform on AWS and Claude Models on Google Cloud (Anthropic managed). On Claude Platform on AWS, the events are generated within the Compliance API and not in AWS CloudTrail. On Claude Models on Google Cloud (Anthropic managed), the events are likewise generated within the Compliance API, and you read them with Google Cloud credentials.